In Anthropic's Enterprise AI Transformation Guide for Life Sciences, three of the five pilot metric dimensions are adoption, efficiency and quality. Adoption metrics track how many people use the tools and how often, including daily active users, feature use and session frequency across teams. Efficiency measures document time saved and productivity gains, such as cutting report preparation from weeks to hours. Quality metrics confirm that outputs meet an organization's standards, using accuracy in data extraction, error rates and first-pass approval rates.